**Q: What if someone finds a critical vulnerability while the MCP spec is frozen? Does the fix wait six months?**

It doesn't have to wait. SEP-3398, the Model Context Protocol release-cycle proposal accepted 2026-10-14, keeps critical security corrections possible during freezes through an emergency process. That process requires a full Core Maintainer vote, review from affected implementation maintainers and relevant validation, and approval and validation must be complete before merging. Coordinated disclosure is preserved: public queue entries and release notes must not reveal embargoed vulnerability details prematurely. The proposal itself introduces no new protocol attack surface, authentication behavior or handling of user data.